**Decision guide: scheduling an agent built with launch-your-agent**

The `launch-your-agent` Claude Code skill guides a technical founder through four phases of building an agent on Claude Managed Agents. Phase 4 can end with a scheduled deployment, which runs the agent on a clock. The CLAUDE.md file of the anthropics/launch-your-agent repository sets out when that should happen and how.

*Is the use case actually recurring?* If it is, the scheduled deployment is the finale of Phase 4. If the agent does a one-off job, or runs in response to events, the skill is told to leave it unscheduled. Wanting a finale is no reason to put such an agent on a clock.

*How is the schedule created?* CLAUDE.md describes scheduled deployments as native to Claude Managed Agents. They are created through this endpoint:

```
POST /v1/deployments
```

The schedule is given as a cron expression plus a timezone. The deployment is then tested with a manual `/run` call, and the method is stated explicitly with `-X POST`.

*Is the kickoff text safe to repeat?* A deployment's `initial_events` are replayed verbatim. The kickoff text therefore has to use relative dates and never literal ones. Wording such as "summarize yesterday's activity" keeps its meaning when replayed, whereas text naming a specific calendar day would be sent again with that same day in it.

| Use case | Phase 4 scheduled deployment? |
|---|---|
| Recurring | Yes, with relative dates in the kickoff text |
| One-off | No |
| Event-driven | No |